A dropdown is puzzling the developer of a laundromat machine-status app. He set up two Claude deployments on Azure and expected the same choices for each, yet the US-zone choice was possible for only one of them.

The difference comes from the hosting option of Claude in Microsoft Foundry, which decides whose infrastructure runs inference. Claude is available in Foundry resources in two deployment types, Global Standard and US Data Zone Standard, and the hosting options do not offer them equally:

| Deployment type | Hosted on Azure | Hosted on Anthropic |
| --- | --- | --- |
| Global Standard | Yes | Yes |
| US Data Zone Standard | Yes | No |

His second deployment was hosted on Anthropic, so Global Standard was its only type. To get US Data Zone Standard, he picks a model that is hosted on Azure and selects Hosted on Azure while configuring the deployment.